**Q: Hi all, first server here! Sometimes it will need the person using the AI app to supply some input. Does MCP allow for that, or does information only flow from my server outward?**

MCP allows for it. The data layer of the Model Context Protocol (MCP), its JSON-RPC 2.0 based exchange protocol, includes a category called client features, and client features enable MCP servers to elicit input from the user.

Keep them distinct from server features, through which a server provides tools, resources and prompts. Discovery and utility features round out the data layer. When you look up how your server can ask the user for input, client features is the category to search under.